Early in a long migration session, Ben told Claude Code never to touch the legacy billing folder. Hours later the conversation was summarized, and Claude proposed an edit in that folder.

What Ben saw is compaction, the automatic summarization Claude Code performs when a conversation approaches the auto-compact window. Instructions given only in conversation may not survive it, and his rule existed only as a chat message.

Two things do survive compaction: the project-root CLAUDE.md, the persistent instructions file that Ben writes, and auto memory, the notes Claude writes for itself from his corrections and preferences. His fix is to put the rule in `CLAUDE.md` at the project root:

```markdown
- Never edit files in the legacy billing folder.
```